**Letting tasks use memory after the move to Claude Enterprise**

Tasks draw on a user's memory in Claude Enterprise only when both the admin and the user act: the user enables memory personally, and the admin enables two organization settings. Admins migrating Claude Desktop from a cloud provider should know that one of them also relocates work, sending each user's local projects to their Claude account and possibly moving scheduled tasks in the Claude tab to the cloud. That setting is **Chat and Cowork unified**, and it sits with the other one, **Memory**, in **Organization settings > Capabilities**.